**Blocked today with most of the month's money left**

Hana, a mobile developer, is refused service by her company's Claude apps gateway on the 4th of the month, having used only a fraction of her monthly allowance. Her admin had set both a monthly ceiling and a smaller one for each day.

Each Claude apps gateway spend limit has a `period` field of `daily`, `weekly`, or `monthly`. A scope, meaning the user, group, or organization a cap targets, can hold one cap per period. Every cap enforces independently, and a developer is blocked if over any of them.

These two bodies, for example, coexist on the same scope, with amounts in USD cents:

```json
{"scope": {"type": "organization"}, "amount": "50000", "period": "monthly"}
{"scope": {"type": "organization"}, "amount": "10000", "period": "daily"}
```

Hana passed the daily cap, so her unused monthly room doesn't help until that cap resets or an admin raises it.